**Q: My team is split across the terminal, the Desktop app, and VS Code. Which parts of the Claude Code interface can my mod draw into so everyone sees it?**

The places a mod can draw are called render sites, and each arrives as `e.component` in a `ui.render` hook. These render on Terminal, Desktop, and VS Code:

- `Pane` and `AbovePrompt`
- `UserMessage` and `AssistantMessage`
- `ToolUse`, `ToolResult`, and `ToolGroup`
- `AskUserQuestion`
- `Spinner`

Two more cover all three apps with a version condition. `AbovePromptList`, which is the stack of `AbovePrompt` rows, needs Claude Code v2.1.323 or later. `CommandOutput` also renders everywhere, but in VS Code it needs v2.1.333 or later of the extension.